Before recommending a contracts tool to her general counsel, a legal operations manager wants an inventory of what comes with it, and which parts run on a schedule or a trigger.

The Claude marketplace listing for the Commercial Legal plugin names six components under "What's included": amendment-history, cold-start-interview, customize, escalation-flagger, matter-workspace and nda-review. In that order, they handle tracing contract changes, writing the team practice profile, adjusting that profile, routing issues to approvers, managing matter workspaces and triaging inbound NDAs.

The listing also names three agents. The deal-debrief agent surfaces recently signed agreements with playbook deviations and runs weekly by default. The playbook-monitor agent is data-triggered and proposes playbook updates. The renewal-watcher agent checks the renewal register and also runs weekly by default. Her inventory therefore has nine named entries.